Queries such as "public oncology companies with late-stage pipelines" or "Phase 3 KRAS G12C inhibitors" name no single company or product. They state conditions and ask for whatever meets them. This style of search is called discovery by criteria, and both queries appear as its examples on the Claude marketplace listing for the Maven Bio connector, which provides Claude with structured life sciences data.